A deal lead who badly wants an acquisition approved is tempted to soften a paragraph about the target's reliance on one large customer. The ic-memo skill in Anthropic's `anthropics/financial-services` GitHub repository takes the opposite line for investment committee (IC) memos. It says they should be factual and balanced, presenting both the bull case (the optimistic view) and the bear case (the pessimistic view) honestly.

The skill gives its reason directly: "Don't minimize risks. IC members will find them anyway; credibility matters". Under that instruction, the customer reliance would be stated at its real weight. The memo format gives the deal lead a proper place to respond, since the Risk Factors section pairs each key risk with its mitigants.